**What is lost when a channel leaves Claude Tag**

Taking a Slack channel out of Claude Tag is permanent for Claude Tag's data, with no way to restore it. Stored settings and Bundle Targets disappear immediately. Sessions with their transcripts, memory, routines and published artifacts follow in a background deletion. On the Slack side nothing changes: the channel and its messages remain. The beta Claude Tag API call that causes all this is Remove Slack Channel:

```
DELETE /v1/organizations/claude_tag/slack_channels/{id}
```